No single message text covers a malformed paging token across the directory, project, and session endpoints of the Claude Platform Compliance API. The wording is endpoint-specific, while the status is 400 and the type is `invalid_request_error` throughout. The endpoints concerned list session messages, local and remote sessions, project attachments, projects, group members, groups, role permissions, roles, users, and organizations. All of them paginate with the `page` parameter, not with `after_id` and `before_id`.